**Three lines that shape an MCP tunnel's server certificate**

Three extension lines go onto the server certificate in a manual install of MCP tunnels on Claude Platform (research preview). `extendedKeyUsage = serverAuth` and `authorityKeyIdentifier = keyid,issuer` are two of them. The third meets the rule that the Subject Alternative Name (SAN) include the wildcard `*.<tunnel-domain>`:

```
subjectAltName = DNS:${TUNNEL_DOMAIN},DNS:*.${TUNNEL_DOMAIN}
```

Since `-copy_extensions` is limited to OpenSSL 3.0+, the signing command uses `-extfile`, which OpenSSL 1.1.x also accepts. The file that holds all three lines and is passed to it is `data/tls.ext`.